Find out what your model gateway speaks before you edit any settings on a self-hosted Claude Managed Agents server. A gateway that handles Claude API requests with a single long-lived credential works under the default provider, `anthropic`. Every other case moves `inference.provider` to `gateway` and picks an `inference.gateway.format`:

| The gateway accepts | Format |
| --- | --- |
| Claude API requests, but with short-lived tokens, a credential in another header, or its own model IDs | `anthropic-messages` |
| Amazon Bedrock's InvokeModel format | `bedrock-invoke` |
| The `rawPredict` format of Claude Models on Google Cloud (Google managed) | `vertex-raw-predict` |